**Decision Guide: Choosing Techniques in the algorithmic-art Skill**

In the algorithmic-art skill from Anthropic's anthropics/skills repository, Claude first writes an algorithmic philosophy, a short manifesto for a generative aesthetic, and then expresses it in p5.js. The skill does not want the algorithm picked from a menu of options. The question Claude is told to ask is how the philosophy can be expressed through code, not which pattern to use. The suggestions below are things to consider once the philosophy's theme is clear.

**Is the philosophy about organic emergence?** Consider elements that accumulate or grow over time, random processes constrained by natural rules, and feedback loops and interactions.

**Is it about mathematical beauty?** Consider geometric relationships and ratios, trigonometric functions and harmonics, and precise calculations that create unexpected patterns.

**Is it about controlled chaos?** Consider random variation within strict boundaries, bifurcation and phase transitions, and order emerging from disorder.

**Which values should be adjustable?** Start from the question "What qualities of this system can be adjusted?" The answers go in an object named `params`, which always includes `seed` for reproducibility:

```javascript
let params = {
  seed: 12345,  // Always include seed for reproducibility
  // colors
};
```

Beyond the seed and colors, the skill lists six kinds of parameter, each paired with a question: quantities (how many?), scales (how big? how fast?), probabilities (how likely?), ratios (what proportions?), angles (what direction?) and thresholds (when does behavior change?). Parameters should be designed around the properties that the system needs to be tunable, and the skill advises against thinking in terms of "pattern types".